**The `model` field for agent team teammates**

The `model` field of a subagent definition sets the model for a Claude Code agent team teammate spawned from that definition, provided your spawn prompt doesn't name a model itself. The spawn prompt is the request in which you ask Claude for the teammate. Display mode makes no difference: in-process teammates and split-pane teammates both follow this rule. Agent teams let a lead session coordinate several Claude Code instances; they are experimental and disabled unless you set `CLAUDE_CODE_EXPERIMENTAL_AGENT_TEAMS=1`.